Two consultants compare notes about login trouble. One manages Claude for a design studio on a Team plan; the other supports a manufacturer on an Enterprise plan. Both use Microsoft Entra ID, and both wonder whether their directory is sending Claude two different addresses for the same person.

That problem is the Entra ID SSO/SCIM email mismatch: SCIM provisioning creates a seat using one email attribute, while single sign-on (SSO) sends another, and Claude finds no exact match. It applies to Claude Enterprise plans and to Console organizations that use SCIM provisioning.

The manufacturer's consultant should therefore compare the SCIM attribute mapping with the SSO email claim. The studio's consultant can rule this scenario out, because Team plans don't have SCIM provisioning and so this mismatch doesn't apply to them.